**Claude Fable 5.2 advisors: universal acceptance, encrypted advice**

A Claude Fable 5.2 advisor is accepted by every executor model in the advisor tool, which is in beta. The executor, the model being advised, can stay as it is while a single field in the advisor tool definition changes:

```json
"model": "claude-fable-5-2"
```

Advice from a Claude Fable 5.2 advisor is returned encrypted. Code that reads the advice text is affected by this and should be reviewed before the field changes.